`This session has no saved transcript` is a refusal that Claude Code began showing in v2.1.211. It appeared on attaching to a stopped session that had been backgrounded from another conversation before its first response finished. The message replaced silently starting a blank conversation under the same session ID. Opening the same row from agent view, the research-preview screen that lists background sessions, showed the refusal in the footer.